**Choosing a role by what the person must do**

In a Claude for Government organization, someone who only works with the Claude products and needs no administration is a **User**. Someone who has to manage users, seats and settings in the organization admin portal needs **Owner**. If the job also involves appointing or removing Primary Owners, or changing the seat tier of one, the matching role is **Primary Owner**, which includes all that an Owner can do. An admin looking for a specialized Billing or Developer role will not find one, because these three are the whole set.